**Prompting in place of `temperature`, `top_p` and `top_k`**

For `temperature`, `top_p` and `top_k`, Anthropic's recommended replacement on the Claude API has two parts: omit the parameters from the request, and use prompting to guide model behavior. No substitute parameter is named. The change is needed under API version `2026-10-21`, which removes all three and answers with a 400 error when they are sent. It also avoids the 400 that earlier API versions return for non-default values on Claude 4.7 and later models and Claude Mythos Preview.